**Choosing compromise steps when no banner or Beta token is shown**

Some steps of the Claude Enterprise MCP tunnel compromise response depend on the banner or **Beta token** on the tunnel's page, but an organization without access to MCP tunnels sees neither. One test settles the choice. A token that allows rotation only maps to the **Beta token** steps, while a token whose value can be displayed maps to the "This is a beta tunnel" steps. The token to test is the one the page labels **Tunnel token**.